`bearer` is the Claude Tag Bundle credential type for header-based authentication. Each object in its `headers` list has a required `name` and a required, secret `value`. Claude Tag adds those headers to Claude's request and replaces any header that already has the same name. A `value` is the header's whole value, scheme included, and it can't begin or end with a space. The type belongs to the Claude Tag API, which is in beta for Claude Enterprise organizations only.

```json
{
  "type": "bearer",
  "headers": [{"name": "Authorization", "value": "Bearer YOUR_TOKEN"}]
}
```